**Q: My travel-planning agent runs in Claude Managed Agents. I want its searches limited to certain sites and tied to the traveler's location. Where do those go?**

Both go on the `web_search` entry of the agent toolset. In Managed Agents, web search is part of that toolset and is on by default once the toolset has been added, so there is no separate tool to enable. The entry accepts domain lists for your site restrictions and `user_location` for the location.

Three settings are not available for web search in Managed Agents: `max_uses`, `citations` and `cache_control`. If your design relies on `max_uses` to limit the number of searches, that setting exists in the Messages API, where it goes on the `web_search` tool in the request's `tools`.